**I want 300-character skill names on our self-hosted Claude Managed Agents server. Which setting do I bump?**

The setting is `skills.max_name_chars` (`CMA_SKILLS__MAX_NAME_CHARS`), but it won't reach 300. It defines the longest `name` that a `SKILL.md` file can have, starts at `64`, and tops out at `255`.

If the goal is to fit more explanation, the `description` in `SKILL.md` has far more room. Its length limit comes from `skills.max_description_chars` (`CMA_SKILLS__MAX_DESCRIPTION_CHARS`), which defaults to `1024` characters. After changing either value in the settings file, restart your servers.